**Community listings and MCP App entry points**

A Community listing is a directory listing from which users can install a connector in Claude, and connectors installed this way can't have global entry points, the tool marks that let people open an MCP App without asking Claude. When a user installs from a Community listing, Claude shows none of that connector's MCP Apps on the Artifacts page or in the sidebar. Pinned apps are included in this restriction. The user can open the app by asking Claude for it in a conversation.